Japanese Consumption Tax registration by Anthropic is relevant to Japanese customers who use Claude in Amazon Bedrock. Anthropic will register for the tax once it becomes a Japanese Consumption Taxpayer, a status that it reaches by exceeding the legal thresholds. FY2026 is the earliest point at which this can occur, so the year is a lower bound and the registration stays conditional on those thresholds.